The Similarweb plugin for Claude includes two advertising tools and two segment tools in its Claude marketplace listing. The advertising pair is get-websites-ppc-spend and get-website-analysis-ad-networks-agg. The segment pair is get-segments-traffic-and-engagement and get-segments-traffic-sources. The two segment names end the same way as two of the plugin's website tools, get-websites-traffic-and-engagement and get-websites-traffic-sources.